**Beginner question: is GDPval a coding benchmark? I saw it among Anthropic's Claude effort results.**

It targets knowledge work. GDPval comes from OpenAI's 2025 publication "GDPval: Evaluating AI Model Performance on Real-World Economically Valuable Tasks." The model produces knowledge-work deliverables, and each one is graded against a rubric for its task. Anthropic ran GDPval for its "Optimizing for cost and intelligence" guide, where it is one of four benchmarks behind the Claude Fable 5 effort comparison, alongside WideSearch, DeepWideSearch and BrowseComp. In that run a Claude model applied the grading, so absolute scores may differ from published GDPval results. For software engineering, the same guide uses a different benchmark, SWE-bench Pro.